The AWS Startups Solution Architecture plugin in the Claude marketplace uses "startup" to describe a set of technical constraints. Its listing gives three of them: "no dedicated platform or security team, a cost ceiling that is someone's runway, and a deadline that is a funding milestone." In the plugin's own wording, "Startup here means the technical constraints are startup constraints."